**Someone in code review proposed replacing our tracing dependency with a package whose name ends in `-httpx2`, now that we run `anthropic` Python SDK 1.x. Approve it?**

I would ask for a different fix. Instrumentation and mocking libraries that patch `httpx` miss 1.x requests because the SDK now uses the `httpx2` fork. The remedy is to keep those libraries and call `httpx2.alias_httpx()`, which makes `import httpx` resolve to `httpx2`, before they or `httpx` are imported. For instrumentation, put it at the top of the application entry point:

```python
import httpx2

httpx2.alias_httpx()
```

Swapping in a `*-httpx2` instrumentation package is not the fix. Before depending on any package with such a name, verify that it is a real, populated release. The alias is for applications only and does not belong in a library's import path.